The `video-sdk/windows` skill, part of the partner-built Zoom plugin in Anthropic's `knowledge-work-plugins` repository, sends readers to two external resources for the Zoom Video SDK for Windows. One is Zoom's official documentation at https://developers.zoom.us/docs/video-sdk/windows/. The other is a sample repository on GitHub, `zoom/videosdk-windows-rawdata-sample`, which the skill lists under its sample repositories.